Maggie Flinn, Lead Program Manager at HubSpot, said she prepares executive decks by uploading raw analysis to Claude Cowork with a clear ask. She gets back a narrative arc with speaker notes, and the structure and framing are usually 80 to 90% usable. Her rework goes into the parts that need her own context, like pressure-testing whether the asks are realistic given actual resourcing constraints. She doesn't run with the first output, instead iterating with follow-ups such as "flag where I'm under-resourced" or "reframe this as an ask instead of a status update."